Two terminals are open on Fatima's screen, each running Claude Code on the same project: one for the server code and one for the tests. She keeps retyping the plan from one window into the other so that both sessions know which steps are finished.

Claude Code can share one task list across sessions. The task list is Claude's to-do checklist for multi-step work, with each item marked pending, in progress, or complete. Setting the environment variable `CLAUDE_CODE_TASK_LIST_ID` makes Claude Code use a named directory in `~/.claude/tasks/`. Fatima starts each session with the same name:

```
CLAUDE_CODE_TASK_LIST_ID=my-project claude
```

The list fills only in sessions that have the task-tracking tools. In a session that lacks them by default, she also needs `CLAUDE_CODE_ENABLE_TODO_TOOLS=1` set when she starts Claude Code.